# Four Mistaken Beliefs About Tracing Claude Calls from Python

Each belief below concerns OpenTelemetry tracing of Claude API requests in Python, and each is followed by the correction.

**"Disabling spans is all or nothing."** The Anthropic Python SDK has a per-client switch. Writing `quiet_client = Anthropic(open_telemetry=False)` turns spans off for that single client.

**"A conversation ID has to be fixed when the client is constructed."** It can be set for one call, on a copy of the client returned by `with_options()`:

```python
message = client.with_options(
    open_telemetry={**client.open_telemetry, "conversation_id": "conv_42"}
).messages.create(
    model="claude-opus-5-6",
    max_tokens=1024,
    messages=[{"role": "user", "content": "Hello, Claude"}],
)
```

**"`with_options()` adds my new key to the existing tracing settings."** It swaps out the whole `open_telemetry` option. The dict you pass is all that the copy has, which explains the `**client.open_telemetry` unpacking in the code above.

**"Only SDK users can link Claude API spans to their own traces."** SDK users link them by making the call inside one of their own spans. Code that uses raw HTTP or another client links them by injecting the active span's trace context into the request headers. The injection adds a `traceparent` header beside the API key, version and content type headers:

```python
import os

from opentelemetry.trace.propagation.tracecontext import TraceContextTextMapPropagator

headers = {
    "x-api-key": os.environ["ANTHROPIC_API_KEY"],
    "anthropic-version": "2026-10-21",
    "content-type": "application/json",
}
TraceContextTextMapPropagator().inject(headers)
```

After the last line runs with a span active, the dict holds four entries: `x-api-key`, `anthropic-version`, `content-type` and `traceparent`.